**When a Claude Tag admin can't delete a bundle**

A delegated Claude Tag admin can normally delete bundles of credentials for Claude in Slack, just as an Owner can. If a channel rule names the bundle, however, that admin isn't permitted to remove it and has to hand the job to an Owner of the Claude organization. Whether a rule names the bundle is what determines who may choose **Delete bundle** from the menu on the bundle's page.